Going from 4096 to 20000 output tokens, from `high` to `low` effort, and from thinking off to adaptive is how a typical Messages API call reaches Claude Sonnet 5.6. A Claude Sonnet 5.5 original in Python looks like this:

```python
client.messages.create(
    model="claude-sonnet-5-5",
    max_tokens=4096,
    thinking={"type": "between_tools"},
    output_config={"effort": "high"},
    messages=[{"role": "user", "content": "..."}],
)
```

On `claude-sonnet-5`, the thinking type would be `"disabled"`. Either version ends up with `model="claude-sonnet-5-6"`, `max_tokens=20000`, `thinking={"type": "adaptive"}` and `output_config={"effort": "low"}`.